A custom widget in Claude for iOS, in beta on the Pro, Max, and Ultra plans, loads new data when iOS decides. For a widget that the user looks at often, new data can be expected every 15 to 60 minutes. Updates may take longer at certain times of day, for example at night.